Always-on adaptive thinking was a launch feature of Claude Fable 5 and Claude Mythos 5 on June 9, 2026. "Always-on" meant that a request had no way to switch thinking off, and adaptive thinking was the single thinking mode that the two models offered. The setting that disables thinking was not supported on either model:

```
thinking: {"type": "disabled"}
```